**Can I start with hillclimb if I have no eval yet?**

*New to all this. I built a small app on Claude and was told `/claude-api hillclimb` would tell me how good it is. I haven't set up any tests. Is that where I begin?*

Not yet. Hill-climbing means improving a Claude-powered app round by round against a fixed eval, so it presumes the eval exists. It begins at the point where eval-building ends: you already have a way to measure the app, and your goal has shifted to moving one of the numbers it reports. Build the eval first. Once it produces a measurement, `/claude-api hillclimb` has a starting point to compare against, and it can work on the number you care about, whether that is quality, cost or latency.